**Self-check: the technology behind large language models like Claude**

These questions suit a learner who has finished "Generative AI fundamentals," a lesson in Claude Academy's AI Fluency Framework Foundations course. Try each one before reading the answer.

**1. What is the lesson meant to leave you able to do?**

It sets two aims. The first is defining generative AI and explaining how it differs from other types of AI. The second is recognizing generative AI's key characteristics and its technological foundations.

**2. What made large language models (LLMs) like Claude possible?**

A complete answer has three parts: algorithmic breakthroughs such as the transformer architecture, vast training datasets, and powerful computing.

**3. A classmate answers question 2 with "powerful computing." What is missing?**

The classmate has named one foundation of three. Breakthroughs in algorithms and very large training datasets also belong in the answer.

**4. How do LLMs like Claude learn?**

Their learning happens through pre-training and fine-tuning. An answer that mentions only one of them is incomplete.

**5. How do questions 2 and 4 differ?**

Question 2 asks about the developments that allowed these models to exist: algorithms, data and computing. Question 4 asks about the processes by which the models learn, namely pre-training and fine-tuning. Keeping the two lists separate avoids errors such as offering "fine-tuning" in place of "powerful computing," or listing the transformer architecture as a learning process.